A technology journalist named Otávio is drafting a piece on banks that connect AI assistants to their systems. He has found one bank's plugin but needs to describe accurately, and with attribution, how deep the connection is said to go.

The plugin is PicPay's, listed on the Claude marketplace at claude.com/marketplace/plugins/picpay. Its description is written in Portuguese and opens with this sentence: "Integre a inteligência artificial diretamente ao core banking do PicPay." Translated, it invites the reader to integrate artificial intelligence directly with PicPay's core banking.

Otávio can therefore write that, according to PicPay's listing, the plugin integrates AI directly with PicPay's core banking. Because the wording is PicPay's own description on its marketplace page, he attributes the claim to PicPay and quotes the Portuguese line exactly when he wants the original phrasing.